**Objects, stored values and inheritance in the Claude Tag API**

The Claude Tag API, a beta for Claude Enterprise organizations only, represents each set-up Slack channel or workspace as an object. Both kinds carry the same fields: their IDs, their settings together with the source of each, and when they were set up and last changed. They differ in two places in the JSON. The `type` is `slack_channel` or `slack_workspace`. The `slack` field, which holds Slack's own identifiers, contains `workspace_id` and `channel_id` for a channel but only `workspace_id` for a workspace.

Each object also has an API ID, found by a lookup on Slack's IDs. Get Slack Channel takes the one prefixed `slch_`, and Get Slack Workspace takes the one prefixed `slws_`. With the Enterprise Admin API key in `ANTHROPIC_API_KEY`, the Python SDK reads both like this:

```python
client = anthropic.Anthropic()

channel = client.beta.organization.claude_tag.slack_channels.retrieve(
    "slch_011CZkZmRt4vNq8sHbYw2KdX"
)
print(channel.settings.enabled)

workspace = client.beta.organization.claude_tag.slack_workspaces.retrieve(
    "slws_011CZkZnWa7xPc3uJfZe5LgT"
)
print(workspace.settings.instructions)
```

The channel read deserves care. A channel can store a setting itself or inherit it, and Get Slack Channel without `include_inherited` returns only what is stored. Since the call above omits that parameter, an inherited `enabled` setting is `null` in the response JSON. That `null` says that the channel holds no value of its own. It doesn't say that Claude is off. The way to learn whether Claude is on is to read what applies in the channel.